**Agent view says `possibly low memory — free some up and retry`. So Claude Code has confirmed my machine ran out of RAM?**

No, the note is a hypothesis and not a confirmed cause. Claude Code's agent view (`claude agents`, in research preview) adds it to a row's status only when several things coincide: the background session's process exited before it finished starting, it exited silently without writing an error, it wasn't stopped by a signal, and the host reported low memory at that moment. The status names the exit alongside the note. Had the process written an error before exiting, the row would show that error instead.